A consumer-electronics comparison site needs a model that knows recent gadgets and will stay available for a good while. The product manager asks for both dates per candidate.

| Model | Reliable knowledge and training data cutoffs | Retirement not sooner than |
| :-- | :-- | :-- |
| Claude Opus 5.6 | October 2026 | December 21, 2027 |
| Claude Sonnet 5.6 | October 2026 | December 21, 2027 |
| Claude Fable 5.2 | June 2026 | November 9, 2027 |
| Claude Haiku 5.5 | June 2026 | October 7, 2027 |

Claude Opus 5.6 and Claude Sonnet 5.6 lead on both counts, with the later cutoffs and the later retirement floor. Each retirement date is an earliest date, not a scheduled shutdown. It is also Anthropic's commitment only for the platforms that Anthropic operates; partner-operated platforms set their own dates.